**`computer_toolset_20260801`, `browser_toolset_20260801` and where deferral is set**

`computer_toolset_20260801` (computer use) and `browser_toolset_20260801` (browser use) are Claude API entries that each contain several member tools. They handle `defer_loading`, the setting that delays loading until tool search discovers a tool, differently from an ordinary definition. It is specified per member tool inside the entry's `configs` object, and it has to resolve to one shared value across every enabled member. Placing `defer_loading` directly on the toolset entry causes the request to be rejected.